# The "M&A Diligence — Standard" Schema in claude-for-legal

Anthropic's claude-for-legal GitHub repository contains the corporate-legal plugin, also called the Corporate Counsel plugin. Its tabular-review skill includes a reference file, `references/ma-diligence-columns.md`, which defines the default columns for a buy-side review of a target company's contracts. The file describes the schema as "a starting point, not a checklist." Reviewers add or cut columns for each deal, since the purchase agreement's reps and the request list determine what actually matters.

The schema is YAML. A top-level `schema:` key holds a `name` and a list of `columns`. Every column carries an `id`, a `label`, a `type` and a `prompt`, which is the question put to each contract. Columns of type `classify` also carry an `options` list.

```yaml
schema:
  name: "M&A Diligence — Standard"
  columns:
    - id: counterparty
      label: "Counterparty"
      type: verbatim
      prompt: "Name the contracting party other than the target entity, exactly as it appears."
```

Five types appear in the schema. The `verbatim` type covers `counterparty`, `governing_law` and `notices`. The `date` type is used once, for `effective_date`. Three columns are of type `duration`: `term`, `termination_notice` and `confidentiality_term`. Two are `currency`: `liability_cap` and `minimum_commitments`. The rest are `classify` columns, each with a fixed list of options.

In order, the 21 column ids are `counterparty`, `agreement_type`, `effective_date`, `term`, `auto_renewal`, `termination_for_convenience`, `termination_notice`, `change_of_control`, `assignment`, `exclusivity`, `liability_cap`, `indemnification`, `governing_law`, `dispute_resolution`, `most_favored_nation`, `minimum_commitments`, `ip_ownership`, `confidentiality_term`, `insurance_requirements`, `audit_rights` and `notices`.